When a Claude API organization with zero data retention (ZDR) wants to call Claude Fable 5.1, it has two possible routes. Anthropic may have expressly authorized ZDR use for that organization, with Enterprise Frontier Safeguards being one example. Otherwise, the organization needs to turn on data retention. The requirement comes from the model's category: Claude Fable 5.1 is one of the Covered Models, which require 30-day data retention.